**How do I turn off just the built-in `/ship` in Claude Code and leave `/steward` alone?**

Use the `skillOverrides` setting with the built-in command's settings name, which is `ship-local` and not `ship`. In a Claude Code settings file, add this entry under `skillOverrides`:

```json
"ship-local": "off"
```

Restart Claude Code for the change to apply. This option requires Claude Code v2.1.333 or later, and it turns off only `/ship`, the built-in command that opens a pull request or merge request. If your aim is to let a custom `/ship` skill or command load, also remove any `skillOverrides` entry that turns off your own command, such as `"ship": "off"`, before you restart.